**Q: There's a `mods/` folder under `claude-code/` in the claude-code-playground repo. I assume "mods" just means modified `settings.json` files?**

It means something else. In anthropics/claude-code-playground, `claude-code/mods/` holds mods, which the `claude-code/` README defines as "plugins that change what Claude Code does or draw their own UI". A mod is therefore a plugin, and it either alters Claude Code's behavior or draws an interface of its own. Examples of `settings.json` have a separate home in `claude-code/settings/`. The repository is maintained by the Anthropic DevRel team and is not an official Anthropic product. Like the other entries under `claude-code/`, the mods are personal setups shared as-is, not recommendations.